**How can I tell that a Claude Code download is authentic? Is there a signature for each binary?**

*New to this. Do I need to check a separate GPG signature per platform?*

One signature covers them all. Every Claude Code release publishes a `manifest.json` file listing the SHA256 checksum of each platform's binary, and that manifest is signed with an Anthropic GPG key. Once you verify the manifest's signature, you can trust the checksums in it, and through them every binary it lists. The release version matters: manifest signatures are available from `2.1.89` onward. Releases before that do publish checksums in `manifest.json`, but without a detached signature (a separate signature file) to verify.